**Accounting for usage that traces missed**

OpenTelemetry spans can leave gaps in Claude API usage: delivery is best effort, and callers can switch off sampling for their requests. Requests without spans are still counted elsewhere, typically within 4 hours, and that count can be split per Developer API key by grouping on `api_key_id`, for example when a key may have leaked. The place to get these figures is the Usage and Cost Analytics API.